To find out whether a particular cloud commitment is active, expiring or underutilized, how it is utilized day by day, and which resources it covers, a user can ask Claude in plain language. These commitment-level details are available through the Archera connector, the Claude marketplace listing that links Claude to a company's AWS, Azure and Google Cloud commitment portfolio.